**Cleaning up old egress rules, I found one for `api.anthropic.com` tagged "MCP tunnel bootstrap." The tunnel is running fine. Safe to delete for good?**

Not for good. In a Claude Enterprise MCP tunnel stack, the `setup` component connects to `api.anthropic.com` on 443 TCP each time it runs with a setup token, and the first deployment is only one such run. Replacing the CA later is another, so that host has to be reachable again then.

The tunnel looks healthy because runtime traffic takes a different path: `tunnel-client` connects to `elm.relay.anthropic.com` and `maple.relay.anthropic.com`. Either keep the rule, or make restoring it a step before any future `setup` run with a setup token.